**Tab titles, download fields and invisible markup as attack routes**

A hostile site can place text in elements that never display, and it also influences a tab's title and URL and a download's `url`, `path` and `error`. Hidden text stays away from Claude when page reads come from rendered output (visible text or the accessibility tree) and not from raw DOM source. The tab and download values need the same distrust as anything else a page provides. Applications report those values in the `browser_state` block of the Claude API's browser use tool, `browser_toolset_20260801`.